A finance controller at a manufacturer has two questions when engineering asks to adopt an AI model: will there be another bill to reconcile, and can the spending count toward what the company has already promised to spend with Microsoft?

Claude in Microsoft Foundry addresses both. Customers receive a single consolidated invoice. For eligible customers with a Microsoft Enterprise Agreement, Claude usage draws down a Microsoft Azure commitment.

The second answer carries a condition. The drawdown applies to customers who have a Microsoft Enterprise Agreement and who are eligible, so the controller should confirm that her company meets both before counting Claude usage against the commitment. This billing goes with the Azure-native design of the offering, which also works with existing Azure identity, networking and governance controls.